**What labels should I put on the matches from my upgrade search?**

*I'm tracking our `anthropic` Python SDK move from 0.x to 1.x in a spreadsheet, one row per search match. What goes in the "action" column?*

Use four labels, and assign one to every row before you change any file:

- **SDK call site:** edit it.
- **Unrelated use of the same name:** leave it. Examples are `urllib.parse`, a pydantic `.parse_obj`, or `httpx` calls to other services.
- **Test:** edit it, and make sure it still checks something meaningful afterward.
- **Docs, README snippet or notebook inside the scope:** edit it.

Three of the four labels lead to an edit. Keep the sheet when you finish, because the hit list is your checklist, and re-running the same searches at the end is your verification.